The harness of Claude Managed Agents (beta), meaning the pre-built layer that operates Claude as an autonomous agent in managed infrastructure, has performance features built in. Prompt caching is one of them and compaction is another, alongside further optimizations. Their purpose is to help the agent produce outputs that are both high in quality and efficient.